Sessions with telemetry disabled once handled permission for browser actions through the Chrome extension's own prompts. Version 2.1.251 of Claude Code ended that exception: every browser action now passes through Claude Code's permission checks, whether telemetry is on or off. The feature affected by this change is Claude in Chrome.